Atomic claiming of work items on the server, together with get-or-create handling of each session's Modal Sandbox, is what lets a duplicate webhook delivery slip through without anything relying on it being caught. Because those two properties hold, the in-memory filter on event IDs can stay best effort, even though Modal may serve a retry from another container. This reasoning applies to the delivery deduplication in the Modal self-hosted sandbox demo, part of Anthropic's claude-quickstarts repository.